A job-interview practice app froze every request setting at session start, because someone read that changing a request discards Claude's earlier reasoning. Now the final feedback report gets cut off at a limit chosen for short questions.

The freeze goes further than preserved thinking requires. On the Claude API, the prefix check verifies that the conversation before a replayed `thinking` block is unchanged, and today these parameters are outside that compared prefix: `model`, `max_tokens`, `temperature` and other sampling parameters, `tool_choice`, `metadata`, `stop_sequences`, `stream`, `service_tier`, `output_config` (including effort) and the `thinking` configuration itself.

The app can raise `max_tokens` and effort for the report without editing anything. `model` needs more care: changing it is not a prefix edit, but it triggers the separate model check, reported as `model_binding_mismatch`.